Users of Ingrid's business-plan checker sit watching a spinner. Her code asks Claude about the market, waits for the answer, asks about operations, waits again, and then asks about finances, although none of these questions uses another's answer.

Independent requests like these suit a parallelization workflow, in which a task is split into sub-tasks that run simultaneously before a final step aggregates their results. Faster execution is one of the pattern's benefits: since the sub-tasks run in parallel, the total time is often less than with a sequential approach. Ingrid sends the market, operations and finance requests at the same time, collects all three results, and makes one last request to Claude to combine them. The time saving is common but not guaranteed in every case.